# Troubleshooting: a tool call is blocked in a Claude Agent SDK application

**Symptom.** The agent tries to use a tool and the call is blocked for no obvious reason, or a hook's rewritten arguments have no effect. A hook is a callback function that the Claude Agent SDK runs on an agent event, and a `PreToolUse` hook runs before a tool call.

**Check 1: what the hooks return.** Log the permission decision and the reason from every `PreToolUse` hook, then search the log for `'deny'`.

**Check 2: what the hooks match.** A matcher is the pattern, such as `"Write|Edit"`, that the SDK tests against the tool name. One that is too broad runs the callback on tools you never meant to cover, and an empty matcher matches all tools.

**Check 3: the text of the tool result.** Two messages point at `updatedInput`, the field in which a hook returns modified tool arguments:

* `returned updatedInput that failed schema validation`
* `returned updatedInput that the tool refused`

Either one means that hook's `updatedInput` needs fixing. The value replaces the tool's whole input, so it has to carry the unchanged `tool_input` fields along with the edited ones.

**Check 4: the shape of the return value.** If the modification isn't applied, confirm that `updatedInput` sits inside `hookSpecificOutput` rather than at the top level, and that `hookEventName` is there to identify the hook type. In TypeScript:

```typescript
return {
  hookSpecificOutput: {
    hookEventName: "PreToolUse",
    permissionDecision: "allow",
    updatedInput: { command: "new command" }
  }
};
```

**Check 5: the decision.** When `permissionDecision` is `'defer'`, the modified input is dropped, so that value must not be combined with `updatedInput`.